A security or compliance team at a Claude Enterprise organization may want its data policies applied inline, so that a rejected prompt is stopped before the model ever receives it. The feature for this is Inference hooks. Developers build an HTTPS service, called the AI security server, which either the organization or its security vendor runs. Governed prompts and tool calls go to this service, as do details of some uploaded files in beta, and Claude acts on them after the service has been asked to allow or deny.